# Shared Types in the Claude API's Beta Reference

The Beta part of the Claude API reference defines a set of shared types. Four of them are covered here: beta names, money, error objects and error details.

**Beta names.** A request carries beta names in the `anthropic-beta` header, and the type that describes those names is `AnthropicBeta`. The type accepts either a string or one of its listed values. Three of the listed values are `computer-use-2024-10-22`, `computer-use-2025-01-24` and `output-128k-2025-02-19`, and there are 54 more.

```
anthropic-beta: output-128k-2025-02-19
```

**Money.** `BetaMonetaryAmount` is an object described as "A monetary amount in a specific currency." The currency type, `BetaCurrency`, has exactly one value, `"USD"`.

**Error objects.** `BetaErrorObject` is a union type, meaning that a value of this type is one of several variants. Its variants include `BetaInvalidRequestErrorObject`, `BetaAuthenticationErrorObject` and `BetaBillingErrorObject`, followed by 6 more.

**Error details.** The reference also defines a family of error details objects. Each one carries a field called `error_code`, and that field is fixed to a single string identifying the error. The type name and the code correspond: `BetaCMEKNotRuledOutErrorDetails` always holds `"cmek_not_ruled_out"`, and `BetaStorageInUseErrorDetails` always holds `"storage_in_use"`. A `BetaStorageInUseErrorDetails` object therefore looks like this:

```json
{ "error_code": "storage_in_use" }
```

These types differ in how open they are. `AnthropicBeta` admits a string as well as its listed names, while `BetaCurrency` and each `error_code` field admit one literal value only.